Around 25,000 tokens is the example of a manageable cap on a tool response that Anthropic gives in its guide "Building Effective AI Agents". Limiting what a tool returns helps prevent context exhaustion in an agent. Alongside the cap, the guide says to consider building four features into agent tools, set with sensible defaults: pagination, range selection, filtering and truncation.